Kenji runs simulations that take most of a working day. He has Claude Code pursuing a completion condition set with `/goal`, and the simulation runs as a background shell command. He saw Claude inspect the job after half an hour and now expects an interruption every half hour until evening.

That inspection was a check-in, a prompt in which Claude Code asks Claude to review background tasks that are holding up the goal. Check-ins back off. After the first, Claude Code waits twice as long before each later one, up to four times the first interval. With the 30-minute default, the gaps are:

- 30 minutes until the first check-in
- 1 hour until the second
- 2 hours between every later one

Check-ins need Claude Code v2.1.234 or later. Before v2.1.239, only check-ins delivered while the session was idle backed off, and those delivered at a turn end recurred at the first interval.